Kenji has just finished a bootcamp and is poking at a sample chat project written in TypeScript. He wonders what refreshes the page while he edits the interface, and what runs the server's `.ts` files.

Two tools do these jobs in the Simple Chat App demo from anthropics/claude-agent-sdk-demos. Vite is used for frontend development and provides hot reload. On the backend, tsx executes the TypeScript, which includes files in the `server/` directory such as `server.ts`.

Kenji does not launch the two halves separately. One command, run in the `simple-chatapp` directory after `npm install`, starts both:

```bash
npm run dev
```

The Vite dev server comes up on http://localhost:5173 and the backend on http://localhost:3001. The project root includes `vite.config.ts` and `tsconfig.json` if he wants to look at the configuration.